Recruiters, People team members, hiring managers and RevOps staff at one healthcare company could change their internal offer presentation portal by @-mentioning Claude in plain language, Anthropic reported in September 2026. Claude Tag, the beta product that adds Claude to Slack, was primary maintainer through a dedicated channel: it shipped each code change, deployed it and reported back. The portal, recruiting.tennr.com, was built in Claude Code and launched in July 2026 by Tennr, a patient orchestration platform that automates intake, documentation, authorization and scheduling so that patients reach the right care setting faster.